**Do I have to repeat the original scope list on every refresh, or can I change it? This is for signing in with Claude.**

You don't have to repeat it. Signing in with Claude is a Beta Service, and its refresh request gives you two choices. You can send a narrower `scope`, as long as it holds only scopes that the person approved. If they approved `openid email profile offline_access`, you can ask for a subset, but not for anything outside what they approved.

Or you can leave out `scope`, which gets you every approved scope that's still on for your app. Omitting it works after a narrower refresh too, so narrowing once doesn't give up the other approved scopes.